Fred Turner, CEO of the health insurer Curative, expects agents to appear on the provider side as well as the payer side. A large share of the claims disputes Curative receives already appear to be written by agents, and Turner hopes providers will use agents to negotiate contracts. "There's a clearing price, and the faster you find the clearing price, everybody can get on with providing care," he said. Curative negotiates its own side of provider deals with Gwen, an agent built on Claude.